**Writing a good Claude Design request for launch graphics**

*What should go in my prompt so the launch graphics are easy to verify?*

Cover three things in your Claude Design request. First, name each artboard, meaning each format on the canvas, such as a LinkedIn square or a US Letter one-pager. Second, say which wording is approved and where it lives, for example the approved quote and numbers in `q2-customer-story.docx` and the product line in `approved-lines.md`, and ask Claude to cite the paragraph or line each came from. Third, ask Claude to list its assumptions, including any wording that is its own. Add that where an artboard needs something the files don't have, Claude should say so on the artboard and leave the space empty.